**Q: I have two unrelated feeds, CI failures and monitoring alerts. Can one Claude Code session work on both in parallel through channels?**

A single session can't process them concurrently. Claude Code queues channel events into the session and works through them in order, and notifications that arrive while Claude is busy are delivered together on the next turn and handled as a group. A monitoring alert that lands during work on a build failure waits for the next turn.

To process independent event streams concurrently, run separate Claude Code sessions, for instance one that receives the CI events and another that receives the monitoring events. Channels are MCP servers that push events into a session. They're in research preview, and Team and Enterprise organizations must explicitly enable them.